An overnight data-pipeline audit splits its work among parallel Claude agents. One agent throws an exception, the whole job stops, and the developer wakes to no report.

Failure isolation in the orchestration-mode example for the Claude API (Python SDK, `claude-opus-5-6`) prevents this. Inside `run_workflow`, which handles the application-defined Workflow tool that fans subtasks out to subagents, every subagent runs through `run_one`:

```python
def run_one(prompt: str) -> str:
    try:
        return journaled(prompt, lambda: run_subagent(model, prompt))
    except Exception as error:
        return f"(subagent failed: {type(error).__name__}: {error})"
```

Here `run_subagent` is the nested agent loop, and `journaled` reuses or records its result. Any exception becomes a string that takes the place of that subagent's output, while the others continue.

Empty input is treated differently. With no usable subtasks, `run_workflow` returns `"Workflow error: no usable subtasks were provided.", True`. The main loop sends that message back as a `tool_result` with `is_error` true.